Failed runs of a scheduled Security posture read against the Compliance API Activity Feed are handled by stopping. When a request still fails after its retries, end the run, since the next run reads its whole window again. If runs fail or stop for longer than 4 hours, the next daily re-read, which looks back 15 days, reads the activities they missed.